Site reliability engineer Amara is writing the runbook for error spikes on `web-gateway`. She wants step 2 to drop a responder straight into the gateway code with a question prepared.

A Claude Code deep link, a `claude-cli://` URL that opens a terminal session, can be written as an ordinary Markdown link with a URL-encoded prompt in `q`:

```markdown
2. [Open Claude Code in the gateway repo](claude-cli://open?repo=acme/web-gateway&q=5xx%20rate%20is%20elevated%20on%20web-gateway.)
```

Amara replaces `acme/web-gateway` with her service's repository slug, the GitHub `owner/name` pair. Two things must be true before an engineer clicks. Their machine must have the `claude-cli://` handler registered, and they must have run `claude` in their local clone or worktree. Without a matching clone, the session opens in the home directory. The runbook's host must also allow custom URL schemes, which GitHub-rendered Markdown does not.